Owners on a classic car forum describe their restorations however they like: one mentions carburetor jets, another upholstery color. The site's developer has Claude pack these details into a single comma-separated string and splits it afterward, which breaks whenever a value contains a comma.

An open-ended map won't solve it. Structured outputs on the Claude API require `additionalProperties` to be `false`, so Claude returns only keys named in the schema. For names that can't be known in advance, the schema should be an array of pairs:

```json
{
  "type": "array",
  "items": {
    "type": "object",
    "properties": {
      "key": { "type": "string" },
      "value": { "type": "string" }
    },
    "required": ["key", "value"],
    "additionalProperties": false
  }
}
```

The attribute name now travels as data in `key`, and the only property names, `key` and `value`, are both listed. The forum's code can loop over the items to build its own map.